After a reorganization at a university research lab, the platform lead decides the fallback Claude Code configuration for ungrouped staff is out of date. She may swap in a new version, or she may remove it altogether, and she wants to know whether those are separate operations.

One endpoint in Anthropic's beta organization API covers both. It is called Update RBAC Group Default Claude Code Managed Settings:

```
POST /v1/organizations/claude_code/managed_settings/rbac_group_default
```

A POST here sets the default Claude Code managed settings or replaces the existing ones, and passing `null` clears them. The defaults are what members receive in `rbac_groups` mode when they belong to no RBAC Group in `rbac_group_order`, so those are the people her change reaches. To review the current defaults first, she can send a GET request to the same path.